**Moving a Legacy ZDR workspace to EFS: is more data retained during the switch?**

*We have an existing workspace on Legacy ZDR that has never had a bucket. I know a bucket selection doesn't apply instantly. Does Anthropic hold extra data in the gap?*

Your case is the exception. Ordinarily, when you turn on Enterprise Frontier Safeguards (EFS, in beta on Claude Platform), Sealed Safety Data, meaning encrypted prompts, responses and model reasoning, might go to Anthropic-managed storage until the bucket selection takes effect.

An existing workspace on **Legacy ZDR** (Legacy Zero Data Retention) that receives its first bucket during EFS setup is treated differently. During the wait, Anthropic keeps no more of its data than it did on Legacy ZDR. The exception doesn't cover new workspaces, even in an organization with a Legacy ZDR arrangement.